**How do I verify that Microsoft Foundry really reviews Auto mode actions for our Claude Desktop on 3P users?**

Test it on one device before Claude Code's built-in safety check ends on February 16, 2027. For each model that users can select, start a Code session in Auto mode and then read the diagnostic report. The test passes when the report shows a `verdict` line and doesn't show a `no_verdict` line.

Skip any test instruction about the **Server-side Auto mode checks** setting, because it has no effect with Microsoft Foundry. When a test result tells you to check a gateway, check the proxy that you set with a base URL key such as `inferenceFoundryBaseUrl`, if you use one.